**Q: New to this. How do I see the design options from canva-creator, and what if they don't load?**

The canva-creator skill, from Anthropic's small-business plugin, presents each calendar row's candidate designs through the native Cowork carousel. The carousel renders Canva's autofill result directly, using the connector's authenticated session, and Claude adds a text prompt below it asking which design to use.

If the carousel doesn't render or one position is broken, Claude embeds the permanent PNG export URLs instead. The final fallback is a link to the design's Canva edit URL:

```
https://www.canva.com/d/{design_id}
```

The skill never re-embeds `design.canva.ai` URLs, the autofill thumbnails that it says expire within minutes.